Raw transcripts are what most connectors pass to Claude, leaving it to wade through them, according to the Claude marketplace listing written for Claap. The alternative described there is to structure the material first. Calls are recorded, emails are synced, and every customer signal gets labelled into structured AI fields. Claap is the product that does this, and the result it claims is that Claude works from the complete sales context instead of one part of it.